A cost sheet, pre/post outcomes, learner-safety boundaries and what the listing calls honest funding leads are advertised together on one Claude marketplace page. They accompany a plugin whose stated purpose is to help plan, fund, run and measure a hands-on class in digital skills for older adults. That plugin, by Lex from SigmaStudioz, is Senior Digital Skills Class.